**Troubleshooting: no completion badge for AI Fluency for educators**

*Symptom.* A learner has worked through AI Fluency for educators on Claude Academy, but no completion badge shows in their account.

*Background.* The completion badge marks that a learner has passed the course's final quiz. It is added to the learner's account once that quiz is passed, so the quiz result is the thing to check.

*Check 1: Has the final quiz been taken?* The course closes with a course quiz, and reaching the quiz is not the same as passing it. If it is still outstanding, the time needed is small: there are 6 questions, with a listed duration of about 5 minutes.

*Check 2: Did the score reach the pass mark?* The threshold is 80%. A score of exactly 80% passes, as does anything above it. A score below 80% is not a pass and does not meet the condition for the badge.

*Check 3: Is the learner looking in the right place?* After a pass, the badge belongs to the learner's account. That account is where the learner views it.

*Related question: someone else wants to see the badge.* From the account, the learner can share a verifiable link to the completion badge for AI Fluency for educators, and that link is what to send to the person asking.